For a new warehouse site, a cold-storage company's developer pastes the settings of an existing Claude Enterprise MCP tunnel install into a fresh Argo CD Application. One pasted line says to skip setup.

That line is `setup.skip: true`, and it must not stay that way for the new Application's first sync. Whenever reused values contain it, the developer changes the value to `false`, keeps the values under `helm.valuesObject` in the `source` block, and then syncs.

The setting tends to appear in copied values because installs that use the **Your own CA** option, where the team supplies the certificate authority, set it to `true` after their first sync. If the new install uses that option as well, the order is `false` for the first sync, followed by `setup.skip: true` and a second sync.